**The `/code-review` command in Claude Code**

`/code-review` is a command you type at the Claude Code prompt, inside the session where you are already working. When you run it, Claude examines the changes on your branch, searches them for correctness bugs, and reports what it found in your conversation. The command has an alias, `/review`, so either name starts the same review.

```text
/code-review
```